**Commands you type and skills that load themselves**

Two kinds of help are packaged in the Claude Code plugin that accompanies Claude for commerce, the open-source blueprint for shopping and merchant agents built on Claude. The plugin reads your cloned copy of the blueprint's repository as its reference and uses it to build an agent for your own systems. Steps for installing it are given in the repository README.

The first kind is the command, which a developer invokes by name to get a piece of work done. Consider the two that build agent functionality. `/scaffold-commerce-agent` creates an agent: it asks about your stack, repeats the plan back, and scaffolds a shopping agent, a merchant agent, or both using the reference packages. `/add-commerce-flow` extends an agent that is already there. For one flow, it brings over the flow's skill, connects the tools that skill calls, and authors the flow's first eval cases.

The second kind is the plugin skill, which loads whenever the Claude Code conversation matches it. There are six, on these subjects:

- the architecture
- prompt caching
- UI as tools
- trust and safety
- evals
- merchant operations

The word "skill" appears at two levels, and they should be kept apart. The six above belong to the plugin and load in the developer's Claude Code conversation. Each commerce agent also has five skills of its own. The shopping agent's cover search and discovery, purchase research, planning toward a goal, customer care, and memory and personalization. The merchant agent's cover performance insights, inventory and operations, catalog and listings, pricing and promotions, and marketing campaigns. When `/add-commerce-flow` copies a flow's skill, the destination is the agent being extended.